**Q: I work in cancer genomics, and I heard that searching COSMIC through Claude Science needs a login from my institution. Is that so, and is there anything for imaging?**

You heard correctly. In Anthropic's Claude Science, the `cosmic-database` skill requires institutional authentication. It searches COSMIC for somatic mutations, the Cancer Gene Census, mutational signatures, or fusion events.

Imaging is handled by the other oncology skill, `tcia-database`, whose source is The Cancer Imaging Archive. It pulls imaging series in DICOM, a medical imaging format, from public cancer imaging collections for radiomics or model training.

Both belong to Claude Science's library of pre-built Python skills, which give Claude access to these databases only if they are enabled.